**`io.modelcontextprotocol/logLevel`**

`io.modelcontextprotocol/logLevel` is an optional per-request `_meta` field in the Model Context Protocol (MCP) proposal SEP-2575 (created 2025-06-18). It sets the desired log level for one request and replaces the `logging/setLevel` RPC.

```ts
"io.modelcontextprotocol/logLevel"?: LoggingLevel;
```

Logging is opt-in: the client asks for log messages by explicitly setting a level. When the field is absent, the server MUST NOT send any log notifications for that request. SEP-2575 is a Final historical record, and the current MCP specification holds the binding rules.